**Q: I figured scaling AI mostly means copying whatever worked in the pilot to more teams, plus a required training module. Is that roughly Anthropic's advice?**

A: No. Anthropic's Enterprise AI Transformation Guide argues that scaling success "demands more than replicating what worked." In its view, an organization has to build real capability at every level. The guide also rejects the idea of training as checkbox compliance. It asks leaders to treat training as a strategic opportunity to fundamentally upskill the workforce for what it calls an "AI-augmented future." That is why it describes separate learning journeys for executives, managers and power users, and why it recommends hackathons and certification programs as well.